# Worked example: pausing span delivery on Google Cloud (Anthropic managed)

A team uses Claude through Google Cloud (Anthropic managed) and plans maintenance on its OpenTelemetry collector. The collector is registered as a telemetry destination, meaning an OTLP/HTTP endpoint that receives the organization's exported spans. To stop deliveries, the team calls the Claude API's beta Update a Telemetry Destination operation with curl.

**Address.** The host is `claude.googleapis.com`. The path opens with the team's Google Cloud project, `/v1/projects/$ANTHROPIC_GOOGLE_CLOUD_PROJECT`, continues with `/locations/global/claudeOrganization/invoke`, and ends with the usual Claude API path, `/v1/organizations/telemetry_destinations/$DESTINATION_ID`.

**Credentials.** An Anthropic API key plays no part in this call. The `Authorization: Bearer` header carries a Google access token, which `gcloud auth application-default print-access-token` prints from Application Default Credentials.

**Shared headers.** `Content-Type: application/json` and `anthropic-version: 2026-10-21` are the same two headers that appear in the direct Claude API and Claude Platform on AWS versions of this request.

**Body.** The template's `{}` must be replaced, because an update needs at least one field. The team sets `state` to the type `disabled`:

```bash
curl https://claude.googleapis.com/v1/projects/$ANTHROPIC_GOOGLE_CLOUD_PROJECT/locations/global/claudeOrganization/invoke/v1/organizations/telemetry_destinations/$DESTINATION_ID \
    -H 'Content-Type: application/json' \
    -H 'anthropic-version: 2026-10-21' \
    -H "Authorization: Bearer $(gcloud auth application-default print-access-token)" \
    -d '{"state": {"type": "disabled"}}'
```

The pause has a cost: spans produced while the destination is disabled are not delivered later. After maintenance, the team repeats the command with `{"state": {"type": "enabled"}}`, which restarts deliveries and leaves `delivery_health` as it was.